**Can I race two compaction requests and keep whichever finishes first?**

*Experienced with hedged requests elsewhere, and it seems like a cheap latency win for Claude API summaries.*

Don't do it here. Background compaction, the beta pattern (header `compact-2026-09-04`) where a summary request runs while the conversation continues, allows one outstanding request at a time. A new one may start only after the pending one has been swapped into the history or has failed.

Failure includes a response that arrives normally but has a `stop_reason` other than `"compaction"`. Such a response contains no summary, so you make no swap and keep the full history. Nothing is pending at that point, which frees you to start another compaction request. In Python, a `pending` variable holding the future enforces the rule: start a request only when `pending is None`.